The denominator of a baseline score should not include cases that scored zero because the harness broke. Before iterating on a Claude-powered app with `/claude-api hillclimb`, go through all the zero-scoring baseline cases and look up each in the place where your runner logs failures, which may be an error field on the case or a separate errors sidecar. Drop the ones caused by the harness from the count, and keep the zeros that the grader actually awarded. This sorting into harness error versus grader verdict is the triage of zero-scoring cases.